Late on a release night, a backend developer kept hitting an overloaded model in Claude Code. Each time, he opened `/model`, picked something else, resent his message, and later switched back by hand.

The `fallbackModel` setting automates this. It names backup models that Claude Code tries in order whenever the primary model is overloaded or unavailable. Claude Code moves to the next available backup and stays on it for the rest of that turn.

```json
{
  "fallbackModel": ["claude-sonnet-5", "claude-haiku-5-5"]
}
```

The switch has a cost: that one turn runs with a cold prompt cache on the fallback model. It is also temporary, since his next message tries the primary model first again, so he no longer has to switch back himself.